**Saying openly that an AI policy position has shifted**

"This update reflects that we now use AI in [new category] — the previous language did not cover this." A sentence of that kind belongs in a draft when the organization's AI policy position is really changing, as opposed to merely being extended. The point is that the draft states the shift outright. Claude is given this instruction, along with the sample sentence, by the drafting standards of `policy-monitor`, which ships in the `ai-governance-legal` plugin of anthropics/claude-for-legal.